A lawyer embedded with the product team at a shopping app sees AI features on every roadmap and wants his setup questions to match that work. Anthropic's ai-governance-legal plugin, from the claude-for-legal repository, has a separate set of scenario prompts in its cold-start interview for builders, meaning companies that put AI into their products.

There are three. A PM wants to add an AI feature that surfaces personalized content recommendations based on user behavior. A product team wants to use AI to score leads and prioritize sales outreach. A feature uses AI to make automated decisions without human review in the loop, and here the interview adds: "What triggers a review requirement?" He tells Claude whether each would be a yes, a conditional yes, or a hard no, which builds his use case registry from concrete examples.